# Code review: registering MCP servers in a Python host

The change under review belongs to an AI application that connects to Model Context Protocol (MCP) servers on protocol version `2026-07-28`. It is pseudo-code in the style of the MCP Python SDK, and `app` stands for the application itself.

```python
async with Client(stdio_client(server_config)) as client:
    app.register_mcp_server(client, supports_tools=True)
    app.set_server_ready(client)
```

**Finding: tool support is assumed.** Every server gets registered with `supports_tools=True`, whatever it advertises. MCP exchanges capabilities so that unsupported operations are never attempted. The client declares its own in `io.modelcontextprotocol/clientCapabilities` on each request, and the server reports a `capabilities` object from `server/discover`. From those, each side learns which primitives (tools, resources, prompts) the other handles and whether change notifications exist.

**Suggested fix.** No extra discovery call is needed, since the Python SDK performs discovery while the client connects and makes the results available on the client object.

```python
# Pseudo Code
async with Client(stdio_client(server_config)) as client:
    if client.server_capabilities.tools:
        app.register_mcp_server(client, supports_tools=True)
    app.set_server_ready(client)
```

**Note on the wider design.** This code is part of the application's MCP client manager, the component that connects to configured servers and stores their discovered capabilities for later use. The application relies on that stored information to decide which servers provide tools, resources or prompts, and which of them support real-time updates. An unconditional flag puts wrong data in that record.

The same reasoning covers resources. A server whose capabilities include `"resources": {}` supports the resources primitive and can handle `resources/list` and `resources/read`, so that entry is the one to look for before calling either method.